`disabled_features` is a key in the JSON that a bootstrap endpoint returns to the Claude for Office add-in. The bootstrap endpoint is an HTTPS GET handler that an organization hosts to deliver per-user config, as documented by the `/claude-for-msft-365-install:bootstrap` command in anthropics/financial-services. The key holds a JSON array of feature slugs to lock for one user, with the same vocabulary as the manifest key of that name:

```json
"disabled_features": ["skills.authoring"]
```

For that user, the array replaces the manifest's list and does not add to it. Any org-wide slugs therefore have to be repeated in the response.